**Q: Checking my reading of the single-agent-loop-kit support-desk plan: if `v2` gets reverted, the next change is still called `v3` and isn't measured against `v2`. Correct?**

Correct on both counts. In the worklist of the support-desk example plan in Anthropic's single-agent-loop-kit repository, every change to the system is a numbered variant (`v1`, `v2` and so on), and each variant is compared with the last one that was kept. A reverted variant keeps its number and is skipped. So if `v1` was kept and `v2` reverted, `v3` would be compared with `v1`. That rule is why the plan names `baseline` as the comparison for `v1` but writes `<last kept>` for `v2`, `v3` and `v4`.